**Checking the current condition of a self-hosted work item**

A unit of work in a Claude API self-hosted environment is always in one of five conditions: `"queued"`, `"starting"`, `"active"`, `"stopping"` or `"stopped"`. Code that inspects a work item to learn whether it is still waiting, running or already halted therefore has five cases to handle. The value is found in the `state` field of the beta `BetaSelfHostedWork` object.